**Q: MCP `events/poll`: does the server need to hold state between calls?**

No. Poll is the request/response delivery mode of the MCP Events Extension, and the non-normative SDK guidance in SEP-3415 (created 2026-10-05) describes the server as stateless in this mode. When an `events/poll` request arrives, the server SDK calls the check function for that request and returns the result. The check function is the one function a server author writes to look for upstream changes since a cursor, and it returns the events it found along with a new cursor.

Event types declared `emit_only=True` work differently. They have no check function, so their polls are served from the SDK's in-memory ring buffer of emitted events.